**Anthropic's record of an attached customer key**

Anthropic's record of a customer's key can't be deleted once the key is attached to a workspace linked to that customer under Enterprise Frontier Safeguards (EFS) on Claude Platform. Archiving the workspace doesn't make it deletable, and neither does deleting the customer's user profile as well. The attach is permanent, so it needs consideration before the workspace is created with the key.